Rafael's server at a market research firm has just received Zoom's notice that live media is ready for a focus group. He is working without Zoom's library and needs to know where to connect and what to say first.

The manual WebSocket quick start in the zoom-rtms skill (partner-built Zoom plugin, anthropics/knowledge-work-plugins on GitHub) shows the first phase of Zoom Realtime Media Streams (RTMS). The backend opens a signaling WebSocket to `server_urls` from the webhook payload and sends a handshake request:

```javascript
const { server_urls, rtms_stream_id } = payload;
const idValue = payload.meeting_uuid || payload.session_id;
const signalingWs = new WebSocket(server_urls);

signalingWs.on('open', () => {
  signalingWs.send(JSON.stringify({
    msg_type: 1,  // Handshake request
    protocol_version: 1,
    meeting_uuid: idValue,
    rtms_stream_id,
    signature,
    media_type: 9  // AUDIO(1) | TRANSCRIPT(8)
  }));
});
```

Here `signature` is an HMAC-SHA256 computed beforehand with the client secret. The `meeting_uuid` field also carries the session ID for Video SDK sessions. Rafael then handles responses and connects to the media WebSocket.